**Late results and their per-line token overhead**

A late result is a `tool_result` block that an application sends after it first answered a slow call with `status: "running"`, using async tools on the Claude Messages API. The API attaches short text of its own to late results and to running results, and that text is counted as input tokens. For late results there is also a cost that scales with length: the API adds one or two tokens for each line of the application's output.